**`--push-outcome-on-release` and `post-session` pushes under the git proxy**

The `--push-outcome-on-release` push of a Claude Code self-hosted runner, and any push made by your `post-session` lifecycle hook, are not covered by the Anthropic git proxy, the feature that has Anthropic serve git for sessions. Even with the proxy on, both use the runner host's own git credentials and the host's network path to `github.com`. Keep those credentials out of the global git config, because the runner deletes and replaces it when the proxy is on. This applies to self-hosted environments, in public beta on Team and Enterprise plans.